Message threads, the Messages API feature in which agents send only what is new each turn, is best for active sessions where latency matters, according to Anthropic. The company names three examples. Long-running coding agents benefit because each tool result or file edit adds to the conversation. Computer use agents benefit because screenshots stay with the thread instead of being re-uploaded on every turn. Document and image-heavy workflows benefit because requests are made smaller.